To keep visual interest without going off-brand, shapes that are not text can be colored from Anthropic's accent palette in rotation, moving through orange, blue and green. Those three are the brand's primary, secondary and tertiary accents respectively. The rotation is described under "Shape and Accent Colors" in the brand-guidelines skill, one of the skills for Claude in the GitHub repository anthropics/skills.